**Ending a turn on `BetaMessageThreadAsync`**

`BetaMessageThreadAsync` and `StructuredBetaMessageThreadAsync`, the beta async message threads of the Anthropic Java SDK, gained cancelable turns in version 3.19.0 (2026-12-09). Canceling the future that `send` returns ends the turn, as does closing the stream of `sendStreaming` before its response arrives. The messages that the turn added are dropped from `messages()`, and the next turn can be sent right away, unless the reply arrives at the same moment. Previously the turn stayed in progress until the response arrived, and the thread recorded the reply. This needs Java 9 or later.